**Incubating MCP tasks outside the core release cycle**

A feature inside the core Model Context Protocol specification is constrained by that specification's release cadence. Tasks, which let a server return a handle that the client polls, were given room to change with real-world implementation feedback by being packaged as an official extension. Promotion into the core is intended on two conditions: stabilization and broad adoption. This reasoning belongs to SEP-2663, the Tasks Extension proposal created on 2026-04-27, which records the accepted design without subsequent protocol changes.